Individual tools of the agent toolset can be disabled by name on an `idle` session in the Claude Managed Agents beta, with the permission policy set in the same place. A Python `tools` entry for `client.beta.sessions.update()` that does both:

```python
{
    "type": "agent_toolset_20260401",
    "default_config": {"permission_policy": {"type": "auto"}},
    "configs": [{"name": "web_fetch", "enabled": False}, {"name": "web_search", "enabled": False}],
}
```

The on/off switches live in `configs` and the policy in `default_config`, both keys of the `agent_toolset_20260401` entry. Later updates need to resend both keys, or the policy reverts to `always_allow` and the web tools return.